**Decision guide: does a topic belong in the MCP Scientific Computing Interest Group?**

The Scientific Computing Interest Group (IG) is the Model Context Protocol (MCP) community group for scientific and engineering use cases. Some nearby topics belong elsewhere or are shared with a working group (WG).

**Out of scope**

- *OAuth flows, scopes or token handling.* Authorization and identity mechanics belong to the MCP Authorization IG, so take them there.
- *Designing a unit system, file format or domain ontology.* Existing standards bodies and communities maintain these. The Scientific Computing IG discusses how MCP should interoperate with them, and it leaves their design alone.
- *Building or maintaining an MCP server for one software package, code or dataset.* This is not protocol work. Such a server is still a valuable input when the group gathers use cases.

**In scope, with a related group**

- *Simulations, solver runs, and batch or high-performance computing (HPC) job submission.* The IG looks at how these map onto MCP's tasks architecture for asynchronous execution, progress and cancellation. The Tasks and Events WG is related because Tasks are the foundation for these workflows.

**Overlaps with other working groups**

- *Input datasets, mesh and geometry files, and other large files* connect to the File Uploads WG.
- *Large, hierarchical tool surfaces*, which scientific servers often expose, motivate organizing tools beyond flat lists and connect to the Progressive Disclosure WG.
- *Publishing and discovering servers for shared scientific software and datasets* intersects with registry metadata and connects to the Registry WG.